`"ttl": "1h"` in a Claude API request's `cache_control` does not change how a read refreshes an entry that was cached with a 5-minute TTL, meaning a 5-minute lifetime. When a request reads such a prompt cache entry, the entry's 5-minute lifetime restarts. This holds even if the reading request now asks for the 1-hour duration.